Healthcare teams need to be able to check an AI answer before they act on it, and Anthropic addresses this on its healthcare solutions page: "Answers can be traced back to the source, so you can verify before you act." Alongside traceability, Anthropic gives two more grounds for trust, which are HIPAA-ready infrastructure and safety guardrails designed for healthcare. All three claims are Anthropic's own, and they describe Claude as offered to healthcare organizations.